**Does the orchestrator always wait out the full drain time?**

*I set `--shutdown-drain-sec 70` and assumed every restart now takes 70 seconds, no matter what I send it.*

The number is a ceiling. After `SIGTERM`, the Claude Code self-hosted orchestrator (public beta on Team and Enterprise plans) exits once the poll it already sent and every `spawn-runner` hook have finished. If the drain seconds run out first, hooks still running get `SIGTERM` and the orchestrator exits.

The signal matters too. A second `SIGTERM`, or any `SIGINT`, does the same without waiting.

To see how a shutdown went, find the log line containing `[runner:orchestrator] stop summary:`, which counts hooks and spawn requests by how each one ended. `--shutdown-drain-sec` requires Claude Code v2.1.299 or later.